To display per-subagent status for a multiagent Claude Managed Agents session, an application tracks three moments. A new thread opened by the coordinator arrives as `session.thread_created`, though a consultation of the session's advisor triggers that type as well. A child that awaits input, or has paused at the session's budget cap, arrives as `session.thread_idled`. A child that finished, or whose thread was archived, arrives as `session.thread_terminated`. Neither of the last two covers the primary thread, whose end is reported by `session.status_terminated`.